A restaurant management app started with four tools for its Claude API assistant. After adding inventory, scheduling, supplier orders and reservations, it has fourteen, and a typical question such as "who works Friday?" touches only one. The developer notices that every request begins with a sizable block of tool descriptions and asks whether it's time to change anything.

This is the case tool search is meant for. On Claude Platform, tool search leaves tool definitions out of the context window until Claude requests them. It fits when an agent has many tools, 10 or more, and most aren't needed every turn. It's also worth adding when baseline context usage becomes noticeable.

Fourteen mostly idle tools meet the condition. The developer marks them with `defer_loading: true`, adds a tool search tool, and Claude discovers them on demand.